**Nobody edited the history, yet it changed**

A team is certain that its code never rewrites old turns, but it saves each turn as database rows and reconstructs the messages on resume. That round trip can be lossy, and Claude models with preserved thinking (Opus 5.5+ and Sonnet 5.5+ among them) then lose the reasoning after the changed point (`drop_block`) or fail the request (`error`). The persistence-and-resume check for a Claude API harness asks one thing here: does replay come from ORM objects, or from the stored wire JSON?